**My Python script needs to print progress from a Claude Managed Agents run and stop waiting when it's over. Which events do I watch for?**

Loop over the session's event stream and branch on `ev.type`:

```python
def wait_for_idle(session_id: str) -> None:
    for ev in client.beta.sessions.events.stream(session_id):
        t = ev.type
        if t == "agent.message":
            for block in ev.content:
                if block.type == "text":
                    print(block.text)
        elif t in ("agent.tool_use", "agent.mcp_tool_use"):
            print(f" [{ev.name}]")
        elif t == "session.status_idle":
            return
        elif t == "session.status_terminated":
            raise RuntimeError("Session terminated before going idle.")
```

`agent.message` carries the agent's text blocks. Both `agent.tool_use` and `agent.mcp_tool_use` expose the tool's name as `ev.name`. Return when `session.status_idle` arrives. If `session.status_terminated` shows up first, the session ended before it went idle, so raise an error rather than treating the run as complete.